The fraud-detection skill lives in Anthropic's GitHub repository anthropics/healthcare, at `plugins/healthcare/skills/fraud-detection/SKILL.md`. It screens a corpus of Medicare or Medicaid claims for fraud, waste and abuse (FWA) and turns what it finds into ranked, fully-cited investigation referrals. The intended readers are an SIU (special investigations unit) or a program-integrity team. Its description names the requests it is meant for: running a fraud sweep, screening claims for FWA, finding billing anomalies, or generating investigation referrals over a claims dataset.